**Old edits that surface after the move to Claude Fable 5.2**

A system prompt rewritten during a Claude Opus 5.5 or Claude Fable 5.1 conversation can cause a 400 error once that conversation continues on Claude Fable 5.2, and so can changed tools or altered messages. Continuing such conversations is otherwise supported. These edits don't have to be discovered in production: while traffic is still on the current model, point the prefix check failure test at it. Users of the MCP connector without a pinned tool list should test `claude-fable-5-2` too.